While browsing plugins on claude.com, a newly hired marketing manager comes across a vendor name he does not recognize and wonders what kind of product it is and whether it is meant for people in his role. The entry is Outreach, and its Claude marketplace listing answers both questions in one sentence: "Outreach is an end-to-end AI Revenue Platform for all go-to-market teams." The category the listing claims is an AI Revenue Platform that runs end to end, and the audience it names is all go-to-market teams, with no single job title singled out. The wording is the listing's self-description of Outreach, so he can read it as the vendor's account of what the product is and whom it serves.